**Comparison: advice in a reply versus edits through the text editor tool**

There are two ways to get help with a file from a Claude model such as claude-opus-5-6. In the first, the developer pastes text into a prompt, receives suggested changes, and applies them by hand. In the second, the Messages API request includes Anthropic's text editor tool, `str_replace_based_edit_tool`, and Claude works on the files hands-on through commands that the developer's application executes. The tool lets Claude view, create and edit text files, whether they hold source code or some other text document.

The second approach fits four kinds of work:

1. **Debugging.** Claude identifies and fixes bugs, from syntax errors up to logic issues.
2. **Refactoring.** Targeted edits improve structure, readability and performance.
3. **Documentation generation.** The code base gains docstrings, comments or README files.
4. **Test creation.** Claude analyzes the implementation and writes unit tests from that analysis.

Choosing the tool does not mean giving up the commentary. The exchange ends with claude-opus-5-6, like the other supported models, explaining in full what it found and what it changed. An edit is possible but not certain, because Claude may examine the files and stop there.

Platform choice is unlikely to tip the comparison. The tool is stable on Microsoft Foundry, on Anthropic-managed and Google-managed Claude Models on Google Cloud, on Claude Platform on AWS, on Amazon Bedrock and its bedrock-runtime variant, and on the Claude API. It is zero data retention (ZDR) eligible, although Covered Models are subject to restrictions.